**How does Anthropic characterize what NBIM is doing with AI?**

On the page for its on-demand webinar with NBIM and AWS, Anthropic says that Norges Bank Investment Management (NBIM) "is pioneering the use of Agentic AI to transform their operations." The word "pioneering" is Anthropic's own characterization of its customer, and the stated target of the change is NBIM's operations. The same webinar page identifies NBIM as manager of the world's largest sovereign wealth fund, valued at about $1.8 trillion, and says NBIM uses the session to share its firsthand experience of deploying AI and measuring the impact.